Dele, a cloud engineer at a publishing house, holds temporary AWS credentials: an access key ID, a secret access key and a session token. He has to retire a container of agent memories on Amazon Bedrock and isn't sure where to send the request or how to prove who he is.

For Claude Managed Agents on Amazon Bedrock, the example request to the beta Archive a Memory Store endpoint goes to the regional host `https://bedrock.$AWS_REGION.amazonaws.com`. It is authenticated with AWS credentials through SigV4, AWS's request signing, and the session token travels in an `x-amz-security-token` header. In curl, these options do it:

```bash
--aws-sigv4 "aws:amz:$AWS_REGION:bedrock" \
--user "$AWS_ACCESS_KEY_ID:$AWS_SECRET_ACCESS_KEY" \
-H "x-amz-security-token: $AWS_SESSION_TOKEN"
```

The region appears twice, in the host and in the signing string. Dele adds the path `/anthropic/v1/memory_stores/$MEMORY_STORE_ID/archive` and uses POST, knowing that the archive is permanent.